An app embedding Zoom Phone sends `zp-init-config` only after waiting for `onZoomPhoneIframeApiReady`, according to the partner-built Zoom plugin for Claude in the anthropics/knowledge-work-plugins GitHub repository. The full order runs as follows: the app loads the iframe or script for Smart Embed (Zoom's embedded Phone iframe), waits for that ready signal, then sends the init config and registers its event handlers. In the plugin's phone skill, this sequence is lifecycle stage three, named Initialize UI.